**`AgentOutput` before v2.1.207**

`AgentOutput`, the `Agent` tool's result type in the TypeScript Agent SDK, was published in a narrower form before v2.1.207. It omitted `worktreePath`, `worktreeBranch`, `citations` and `toolStats.frameCount`, as well as the `inference_geo`, `speed` and `iterations` usage fields. It also typed `service_tier` as a fixed union, where the current type accepts any string or `null`:

```typescript
// before v2.1.207: "standard" | "priority" | "batch"
service_tier: string | null;
```

Results recorded by earlier versions can lack fields that the type marks optional.